Existing standards bodies and communities already maintain the unit systems, file formats and domain ontologies used in science. A proposal to design a new one therefore does not belong in the Model Context Protocol (MCP) community's group for scientific use cases. What does belong is the question of how MCP can work with those established standards without re-inventing them, which the MCP Scientific Computing Interest Group lists in scope as "Interoperability with existing scientific standards".